**Side by side: Claude Opus 4.6 and Claude Opus 4.7 with adaptive thinking**

Both models accept `"thinking": {"type": "adaptive"}`, the mode in which Claude determines whether and how much to think. The table compares them on Claude API version `2023-06-01`.

| Setting | Claude Opus 4.6 | Claude Opus 4.7 |
| --- | --- | --- |
| Default `thinking.display` | `"summarized"` | `"omitted"` |
| `temperature` with thinking | Only 1 | Only 1 |
| `temperature` without thinking | 0–1 | Only 1 |
| `top_p` with thinking | 0.95–1 | Only 0.99 |
| `top_p` without thinking | 0–1 | Only 0.99 |
| Prefill | Rejected | Rejected |

**Display.** The `display` field picks the text that thinking blocks hold. Claude Opus 4.6 returns summary text unless you set `"omitted"`, as do Claude Sonnet 4.6, Opus 4.5 and Haiku 4.5. Claude Opus 4.7 returns empty thinking blocks unless you ask for text. That default also covers Opus 4.8, 5, 5.5 and 5.6, Sonnet 5, 5.5 and 5.6, Haiku 5.5, Fable 5, 5.1 and 5.2, and Mythos Preview, 5, 5.1 and 5.2.

**Sampling.** A value outside the table returns a 400 error. The Opus 4.6 column holds for Sonnet 4.6, Opus 4.5 and Haiku 4.5 too, and the Opus 4.7 column holds for Claude 4.7 and later models and Mythos Preview. Watch `top_p` of 1: it works on Opus 4.6, but Claude 4.7 and later models return the error even though the field's description allows 0.99 or more.

**Prefill.** Ending the request with an `assistant` message is rejected by Claude 4.6 and later models and by Mythos Preview. On other models, the API serves such a request with thinking off.